**Resume**, on a paused agent's page in the self-hosted Claude Managed Agents console, is what an administrator clicks to lift a pause set by risk detection. Risk detection pauses agents automatically when **Auto-pause** is on. Two limits apply to resuming. The sandboxes that the pause ended don't come back, and the next check can pause the same agent again.